**Cortellis CMC Intelligence: a Clarivate connector for Claude**

Cortellis CMC Intelligence is a listing in the Claude marketplace on claude.com. It offers an MCP connector, meaning a connection that links Claude to an outside body of content so that the content can be consulted from inside Claude. Here the connector is powered by Clarivate's Cortellis CMC Intelligence, and the content it reaches is Clarivate's global regulatory CMC content, which is human-curated.

The scope of that content can be described along two lines. The first is the stage of regulation: the material covers requirements that apply before approval as well as those that apply after approval. The second is the kind of product: both small molecule and biologic drug products are included. A question about pre-approval requirements for a biologic falls within this coverage, and so does a question about post-approval requirements for a small molecule.

According to the marketplace listing, people use the connector by asking questions in natural language. The listing states that the answers are accurate and referenced, with support from authoritative regulatory sources. It also says that users can navigate complex guidance directly within Claude, and that the material they access there is their subscribed and licensed content.

One tool comes with the connector. Its name is `Cortellis_CMC_Intelligence_Agent`, and it is the only entry under the listing's "Tools" heading.